**Decision guide: what volume to tell a supplier**

The supplier-quote-request skill in the Claude for Manufacturing plugin treats the demand picture as what makes a bid meaningful, and its `bid-comparability.md` reference favours accuracy over optimism. The cases below cover the usual situations.

**The part has a usage history.** Report it from the ERP over a stated window, together with open demand on the books and a forecast or estimate of annual usage marked as a forecast. Annual volumes of 100 and 10,000 draw very different prices, and a bare quantity gets a defensive price at the plant's expense.

**The part is new, or the history is unavailable.** Say so in the request and do not drop the volume information. The reference's sample wording is: "New part, no usage history, initial order 500, annual volume not yet established". A supplier can price against a statement like that. Given silence, the supplier will assume the worst.

**A larger forecast would win a lower price.** The instruction is unconditional: "Never inflate the forecast to get a better price." An inflated number yields a price the supplier cannot hold. The renegotiation then comes at the worst possible moment, usually after the alternate supplier has been qualified and the leverage has moved.

**The request asks about several quantities.** Require a separate unit price for every quantity break, meaning each order quantity at which a price is requested, with one line per break. An average or a blended rate across quantities does not meet the requirement.